`${POSTGRES_DB}_restored`, the test database in a Docker Compose backup test of self-hosted Claude Managed Agents, has loaded correctly when the load command prints `DROP DATABASE` and `CREATE DATABASE` and no error follows. If an error does appear, fix its cause and run that same load command again. Remove the test database when you're finished:

```bash
docker compose exec -T postgres sh -c 'psql -U "$POSTGRES_USER" -d postgres -c "DROP DATABASE ${POSTGRES_DB}_restored"'
```